A setup script for a warehouse label-printing tool contains `ant auth status && echo "ready"`. Its author, Noor, assumed that a successful exit meant the Claude credentials were good.

That assumption is unsafe. In the `ant` CLI, `ant auth status` reports status rather than performing a health check, so scripts should not depend on its exit status. Its value is in the printed text, where the rows marked `(active)` show which credential source and which workspace won:

```text
Credentials
  (active) * Profile (user_oauth) [via active_config]       sk-ant-oat01-EXA...
...

Workspace
  (active) * Workspace                                      wrkspc_01... (Engineering)
```

Here a profile's OAuth sign-in is the credential in use, and the active token is scoped to the Engineering workspace. Noor removes the `&&` check from the script and runs the command herself when she needs to see what the CLI picked.